Every time the data team at Kofi's insurance firm publishes a new plugin to the company's marketplace, Kofi sets by hand how it should be installed. He keeps a reminder in his calendar so that he doesn't miss one.

A marketplace-level default removes that chore. Through the Update Plugin Marketplace endpoint of the Claude API (`POST /v1/organizations/plugin_marketplaces/{marketplace_id}`), Kofi sends `default_installation_preference` once. Each Plugin in that marketplace that has no setting of its own then takes the default as its organization-wide setting, and so does any Plugin added afterwards. The default applies only to Plugins that lack an individual setting.

The marketplace has to be one of the organization's own, since a member's personal marketplace returns 403. The Plugins API serves Claude Enterprise organizations only; Claude Platform (Claude Console) organizations and those with HIPAA readiness enabled are excluded.